`get_final_message()` returns the accumulated message of a streamed Claude API response, and `text_stream` yields the response text piece by piece. In the Anthropic Python SDK, both are exposed by the stream that `client.messages.stream()` opens:

```python
with client.messages.stream(
    model="claude-opus-5-6",
    max_tokens=64000,
    messages=[{"role": "user", "content": "Explain photosynthesis"}]
) as stream:
    for text in stream.text_stream:
        print(text, end="", flush=True)
    message = stream.get_final_message()
```

Passing `stream=True` to `client.messages.create()` is not a substitute here. That form is a raw event iterator and leaves the final message unbuilt.